While packaging a colleague's Zoom client for Linux, a build engineer named Kwame hits a "library not found" error at runtime. His instinct is to install the missing UI libraries from the distribution's package manager.

That would be the wrong fix. The Zoom Video SDK for Linux requires the specific Qt5 libraries that come bundled with the SDK, not the system Qt5. The video-sdk/linux skill in the Zoom plugin (partner-built, in Anthropic's knowledge-work-plugins repository) gives the procedure in two parts: copy the libraries out of the SDK package, then create symlinks inside `lib/zoom_video_sdk`.

```bash
# Copy from SDK package
cp -r samples/qt_libs/Qt/lib/* lib/zoom_video_sdk/

# Create symlinks
cd lib/zoom_video_sdk
for lib in libQt5*.so.5; do ln -sf $lib ${lib%.5}; done
```

The loop takes every file matching `libQt5*.so.5` and creates a link to it whose name drops the trailing `.5`.